Message requests to Claude point at a stored file through a `file_id`, so a Go program holding `upload_me.txt` on disk first has to obtain that identifier from the Files API. It opens the file, defers the close, uploads it as plain text and reads the ID from the returned metadata. With Claude API Go SDK 1.65.0 or newer and no beta header, the upload call is `client.Files.Upload`:

```go
f, _ := os.Open("./upload_me.txt")
defer f.Close()

meta, err := client.Files.Upload(ctx, anthropic.FileUploadParams{File: anthropic.File(f, "upload_me.txt", "text/plain")})
if err != nil {
    log.Fatal(err)
}
fmt.Println(meta.ID) // the file_id
```